While debugging a travel booking assistant, an engineer wants to record the HTTP status and headers of each Claude API reply. The normal C# call hands back only a parsed message object, so the engineer considers rewriting the call with a separate HTTP client.

The Anthropic C# SDK already exposes these details through raw responses. Prefix any HTTP method call on a client or service with `WithRawResponse` to reach the response headers, the status code or the raw response body:

```csharp
var response = await client.WithRawResponse.Messages.Create(parameters);
var statusCode = response.StatusCode;
var headers = response.Headers;
```

In this code, `client` is an `AnthropicClient` and `parameters` is the same `MessageCreateParams` that the booking assistant already builds, so only the prefix is new. If the engineer needs the underlying .NET object, the raw `HttpResponseMessage` is available through the `RawMessage` property of the response.